Expecting a flood of redeliveries, a developer at a ticket resale marketplace sketched a backoff-aware queue for the service that judges staff requests to Claude. She planned to return HTTP 500 whenever the scanner was busy and handle the request on a later attempt.

No later attempt would come. With Inference hooks (Claude Enterprise only), Anthropic retries a delivery to the AI security server in one case: the connection attempt failed. It then tries exactly once more after 100ms, within the same timeout budget, with the same `webhook-id` and the same signature. After the server has responded, with a 500 or anything else, the exchange is never retried.

She can drop the queue and answer each request on first contact with HTTP 200 and a verdict. Since a retry reuses `webhook-id`, that header works as the key for her verdict records.